After pairing Slack with the company's Claude organization, an IT administrator mentions `@Claude` and reads "Claude in Slack is not available for your organization". She spends an hour going through admin pages looking for a toggle she might have missed.

No such toggle exists. Claude Tag, which answers `@Claude` mentions in Slack, can't run when the paired Claude organization has a restricted compliance configuration, such as Zero Data Retention (ZDR). The restriction shows up as either of two messages:

- "Claude in Slack is not available for your organization"
- "Claude isn't available for organizations with restricted compliance settings."

Both point to the configuration of the paired Claude organization, and no setting lifts the restriction. The administrator's next step is to contact her account team.